**Billing Account endpoints in the Zoom Phone API**

Billing Account is one of 47 tags in the Zoom Phone API reference, the file `skills/rest-api/references/phone.md` in the partner-built Zoom plugin of Anthropic's knowledge-work-plugins repository. The tag holds two operations, both read-only GET requests under the base URL `https://api.zoom.us/v2`. The operation `listBillingAccount` lists billing accounts, and `GetABillingAccount` gets the details of the account named by `billingAccountId`.

```
GET /phone/billing_accounts                      listBillingAccount
GET /phone/billing_accounts/{billingAccountId}   GetABillingAccount
```